**Finding last month's proposal from a train**

On the way to a client, Lucía, a freelance interior designer, needs the proposal she made with Claude on her desktop weeks ago. Her laptop is at home, and she is scrolling through old conversations on her phone trying to recall which chat it was in.

The Artifacts page in Claude's sidebar is the quicker route. An artifact is work Claude builds beside a conversation, such as a doc, deck or design, with its own page and link. Every artifact a person makes is saved on the Artifacts page, wherever it was started, and each can be opened again from any device.

Lucía opens the sidebar, goes to Artifacts and picks the proposal. Since it is a doc, she can also correct a price there, because docs, decks and designs are editable in the mobile app.